Create skills is the capability in Claude Enterprise custom roles that lets a member create or upload custom skills. Sharing is handled by three other capabilities. Share skills and plugins with org members covers sharing with specific people in the organization. Share skills and plugins with groups covers sharing with a group. Share skills with the full organization covers sharing skills with everyone in the organization at once.